Web Search is the Claude feature that lets Claude research competitor sites and reviews, for example while building sales battlecards (reference cards about rival companies). It has to be turned on for that research to happen, so users should check the setting before making the request. The new Claude experience is an exception: it has no web search toggle, and Claude searches the web when doing so helps.